**Which beta does Claude Desktop send for tool search, and what happens if my gateway rejects it?**

On third-party (3P) deployments, Claude Desktop sends one of two beta values for tool search, the feature controlled by the `toolSearchEnabled` key (since version 1.21459.0) that loads MCP tool definitions only when needed:

| Connection | Beta sent |
| - | - |
| Foundry | `advanced-tool-use-2025-11-20` |
| Elsewhere | `tool-search-tool-2025-10-19` |

A gateway falls under "elsewhere," so expect `tool-search-tool-2025-10-19`. Should the beta be refused with HTTP 400 or 422, Claude retries without tool search. On a gateway, tool search is on unless you set `toolSearchEnabled` to `false`.